**Who builds customer-facing AI features for Square and Cash App**

Customer-facing AI features for Square and Cash App are built by those product teams in partnership with a group that also makes end-to-end AI products. That group is the AI capabilities team, headed by Bradley Axen when Anthropic interviewed him in October 2026. Square is aimed at sellers and Cash App at consumers, and both belong to Block, whose tools are meant to help businesses and individuals take part in the economy.